**Q: Quick check: after I reopen a Claude Code session, do I need to pick the model again and restate my goal?**

Usually not. With `claude --resume` or `claude --continue`, a Claude Code session loaded from its transcript continues on the model it was using. Certain exception cases exist, so don't treat that as a guarantee for every resume.

A goal carries over as well, on the condition that it was still active when the session ended. Both the model and the active goal are part of the state saved with the conversation, which Claude Code restores alongside the messages, tool calls, and results.